**Q: My understanding is that the claude-cookbooks `review-pr-ci` command starts by pulling the PR's info and diff through the GitHub CLI. Is that correct?**

That's correct. Step 1 of the `review-pr-ci` command in the anthropics/claude-cookbooks repository is called "Gather PR context", and it tells Claude to get the pull request's details and its diff with two `gh` commands:

```
gh pr view $ARGUMENTS
gh pr diff $ARGUMENTS
```

Here `$ARGUMENTS` stands for the number of the pull request being reviewed. The first command supplies the details and the second supplies the diff. Both match patterns in the file's `allowed-tools` list, namely `Bash(gh pr view:*)` and `Bash(gh pr diff:*)`. In the following step, the diff is passed to a `code-reviewer` agent.